List RBAC Group Claude Code Managed Settings is a beta organization endpoint in the Claude API. It lists the RBAC Groups that have Claude Code managed settings, and it orders the results by precedence, with the highest-precedence group first. The request is a GET on the `rbac_groups` resource, without a group ID in the path.

```
GET /v1/organizations/claude_code/managed_settings/rbac_groups
```